**Access audit: three ways an agent comes to hold an MCP server**

To audit MCP access in a Claude Managed Agents (beta) multiagent session, sort each participant by where its servers come from. "Lead" below means the agent that the session runs.

**Its own definition.** The lead and each predefined agent (a saved agent named in a `predefined_agents` list) can use the servers that their definitions declare. A lead whose only configuration is `tools=[{"type": "agent_toolset_20260401"}]` can't call a GitHub server that its researcher subagent alone declares.

**The lead.** An inline agent is defined on the spot by the lead or by a workflow and is never saved. Lacking a definition, it works with the lead's MCP servers and tools, and you can't trim its access by declaring fewer servers. To close this route, turn inline agents off in both places and list at least one agent in each:

```json
{
  "multiagent": {
    "type": "multiagent_20261001",
    "subagents": {
      "type": "enabled",
      "inline_agents": { "type": "disabled" },
      "predefined_agents": ["agent_01J8XkN5uT3vHpLqRfWdY2"]
    },
    "workflows": {
      "type": "enabled",
      "inline_agents": { "type": "disabled" },
      "predefined_agents": ["agent_01Lm4cV8yQ2tNs7XbKdR5h"]
    }
  }
}
```

This `multiagent` type is unavailable on Amazon Bedrock.

**A session override.** Agent configuration overrides passed at session creation can replace the lead's MCP servers. They do the same for its `self` copies, which come from a `{"type": "self"}` list entry. Review the code that creates sessions as well as the saved definitions.

The environment adds a separate gate. In a `limited` environment, creating the session returns a 400 error if the lead, or any agent in either list, declares a server whose host is absent from `allowed_hosts`. Check whether `allow_mcp_servers` is `true` in the environment's networking, because that setting disables the host check.